**Briefing: the Atomic Agents plugin in the Claude marketplace**

Atomic Agents is a plugin listed in the Claude marketplace at claude.com/marketplace/plugins/atomic-agents. It shares its name with the Atomic Agents framework, and the two should be kept apart. The framework is what a developer builds AI agents with. The plugin is a workflow for doing that building. Its listing calls it a "Comprehensive development workflow for building AI agents with the Atomic Agents framework."

The word "agent" has two meanings here. The developer's goal is to produce AI agents on the framework. The plugin also brings specialized agents of its own, and these assist with the development work. According to the listing, they cover four areas:

1. Schema design
2. Architecture planning
3. Code review
4. Tool development

Alongside those specialized agents, the listing names three features of the plugin. The first is guided workflows, the second is progressive-disclosure skills, and the third is best practice validation. All three serve the same purpose as the rest of the plugin, which is building agents with the Atomic Agents framework.

The listing's short summary reads: "Build AI agents with the Atomic Agents framework. Includes specialized tools and best practice validation." Best practice validation is therefore named twice on the page, once in this summary and once in the longer description. When this briefing was prepared, the listing showed 17,460 installs for the plugin.